A research lab has one shared GPU machine whose AWS profile bills a different department. Tomás, the lab's administrator, is happy for Claude Desktop to open SSH sessions on every other server, but not to run Amazon Bedrock requests through that machine's profile.

In Claude Desktop 7.37095.0 or later, an SSH remote session on a Linux or macOS host signs in to Amazon Bedrock with the named AWS profile on that host. To exclude a single host, Tomás uses `sshHostAllowlist`, the list of hosts Claude Desktop may connect to. He keeps the GPU machine's name off the list and confirms that no wildcard entry matches it. New SSH sessions and connections under that name are then refused. He delivers the key where users can't change it, and stops any engine already running there, since the list can't be counted on to end it.